**Briefing: advice that fits the other side's bargaining power**

**Subject.** This briefing covers how the contract-review skill in Anthropic's Small Business plugin tells Claude to handle negotiating context, as set out in the skill's gotchas file.

**Principle.** A recommendation should match the power dynamic between the parties. A startup's first-draft agreement and a Fortune 500 procurement template call for different degrees of pushback. The file says such a template is often non-negotiable on 80% of its terms, and that an unrealistic recommendation wastes the user's political capital.

**Test case.** A Fortune 500 vendor agreement with standard procurement terms sets payment at Net-60, meaning 60 days to pay. The Bad response marks this red, says it should be renegotiated to Net-30, and predicts that the counterparty's legal team will likely accept the change.

**Preferred response.** The Good response marks the term yellow and acknowledges the reality of the situation:

```
Claude: "🟡 Net-60 payment terms. This is longer than typical (Net-30 is standard),
         but common in large enterprise procurement templates. Worth asking for
         Net-45 as a compromise — they may accept it, especially for recurring work.
         Note: if this is a Fortune 500 template, payment terms are often non-negotiable
         in the first engagement."
```

**Related rule.** The same file restricts red flags elsewhere too. Claude is told to save them for genuinely non-standard terms and to omit fair boilerplate entirely, because over-flagging trains a user to ignore the summary.